On the morning of an internal agent training event, one room leader calls in sick. The organizer's only spare volunteer has rehearsed the customer support exercise and has never opened the incident response one.

With the Claude Agent SDK workshop (anthropics/agent-sdk-workshop, Python SDK), that volunteer can cover the room. The breakouts are the exercises in `02-breakouts/` where attendees assemble agents from pre-built tools and sub-agents, and all of them have the same shape:

```
config.py
run.py
README.md
data/
```

They also all use the same runner in `_shared/`. This symmetry is deliberate: someone who learns one breakout can facilitate any of them. The volunteer who knows customer-support will find the same four items and the same runner in sre-agent. The scenario itself differs, so its tricky case still deserves a read beforehand.